**Q: My recollection is that Claude 2.1 cut wrong answers by about 30% over Claude 2.0. Correct?**

Yes. Anthropic reported in December 2023 that Claude 2.1 showed a 30% reduction in incorrect answers compared with Claude 2.0. It gave a second figure alongside that one: Claude 2.1 had a 3-4x lower rate of mistakenly stating that a document supports a claim when it does not. Anthropic attributed both gains to the way Claude 2.1 was trained, namely on real-world, complex retrieval tasks. Both numbers are Anthropic's own, published in its article "Long context prompting for Claude 2.1."